To find out which components in a folder lack tests, a developer using Claude Code can point the question at the folder itself. Typing `@src/components/` in the prompt and asking which ones are missing tests directs Claude Code to that directory, and the answer may include components the developer had missed. The technique is @-mentioning a directory, and it is the kind of reusable tip that engineers promoting Claude Code are encouraged to share with their teams.